Field surveyors using a company's Windows video app often connect from weak rural links. The app's maintainer wants to show a connection-quality badge and to notice proxy or certificate trouble, and he would rather not build on anything outdated.

The Zoom Video SDK reports these matters through network callbacks on `IZoomVideoSDKDelegate`, its event interface. The Windows reference in the Zoom plugin for Claude (anthropics/knowledge-work-plugins) includes `onUserVideoNetworkStatusChanged` for video network status, `onUserNetworkStatusChanged` for the status of a specific `ZoomVideoSDKDataType`, and `onUserOverallNetworkStatusChanged` for overall status. `onProxyDetectComplete` fires when proxy detection completes, `onProxySettingNotification` delivers the proxy settings notification, and `onSSLCertVerifiedFailNotification` fires when SSL certificate verification fails. `onShareNetworkStatusChanged` is also in the template but is deprecated.

```cpp
void onUserOverallNetworkStatusChanged(ZoomVideoSDKNetworkStatus level,
                                       IZoomVideoSDKUser* pUser) override {
    // Called when overall network status changes
}
```

His badge reads `level` here, and the deprecated method stays as an empty body.